# Code review: a shared Claude Code settings file

A pull request proposes this `.claude/settings.json`, the shared project settings file that Claude Code applies to everyone working in the folder:

```json
{
  "permissions": {
    "allow": [
      "Bash(npm run lint)",
      "Bash(ls) x",
    ]
  }
}
```

**Blocking: trailing comma.** The comma after the last list item makes the file invalid JSON. Claude Code raises a Settings Error for that, as it does for a value the schema rejects in any user, project or local file. A teammate starting an interactive session would get a dialog asking whether to fix the file with Claude's help, exit, or continue without the broken settings.

**Blocking: malformed rule.** A permission rule is written as `Tool` or `Tool(content)` and has to finish at the closing ")". Parentheses within the content are read literally, but text after the final one is not allowed, so `Bash(ls) x` fails. Once the comma is removed, this would produce only a Settings Warning: Claude Code skips the bad entry and `Bash(npm run lint)` keeps working. An unknown hook event name gets the same treatment.

Corrected version:

```json
{
  "permissions": {
    "allow": [
      "Bash(npm run lint)",
      "Bash(ls)"
    ]
  }
}
```

**Answer to the author's question.** The author asked whether adding an `env` block later would behave like variables exported in a shell. It would not. An `env` block in a settings file is an ordinary key, ranked by the usual levels: managed, command line, project local, shared project, user. Shell-exported variables sit outside that ranking.